**Q: I assumed changing an existing workspace would be a PATCH or PUT. Which method do I call in the Anthropic Go SDK, and what goes over the wire?**

It is a POST. In the Anthropic Go SDK (anthropic-sdk-go), `client.Organization.Workspaces.Update` modifies a workspace by sending POST /v1/organizations/workspaces/{workspace_id}. The method takes three arguments: a `context.Context`, the workspace ID as a string, and a body of type `anthropic.OrganizationWorkspaceUpdateParams`. It returns `(*anthropic.Workspace, error)`, the same pair that you get when you create or retrieve a workspace. Creating a workspace is also a POST, but it goes to /v1/organizations/workspaces with no ID in the path.

```go
var body anthropic.OrganizationWorkspaceUpdateParams // the changes to apply
workspace, err := client.Organization.Workspaces.Update(ctx, workspaceID, body)
if err != nil {
	return err
}
```